Before any resolution appears, a unanimous written consent sets out who is acting and on what authority. After the title and date, the opening statement records that the undersigned make up the entire board or committee and are adopting the resolutions by written consent instead of at a meeting. The authority is filled in from one of two options:

```
pursuant to [Section X of the [State] General
Corporation Law / applicable operating agreement], in lieu of a meeting:
```

This opening is the one in the standard template of the `/written-consent` skill, which belongs to the corporate-legal plugin in Anthropic's claude-for-legal repository.